A test of middleware is most useful when a failure shows up whichever model the test targets. Before releasing a gateway, proxy or library for the Claude API, you want any rewrite that invalidates thinking, such as moving a `role: "system"` message into the top-level `system` parameter, to surface as an error. One setting gives the prefix-check error on every model with preserved thinking: `prefix_mismatch_behavior` with the value `"error"`.